**Tracing why a connector tool is restricted for a member**

To work out why a Custom-role member of a Claude Enterprise organization has a limited connector tool, look at two places side by side: the grants on that member's custom roles and the per-tool policy for the whole organization. Asking the member what the screen says won't settle it, since identical wording appears for either cause or for both together. The two layers in question are the role grant and the organization-wide tool policy.